**I curled our Idira SWA discovery document from home without credentials and couldn't get it. Does that rule out federating to the Claude API?**

It rules out one mode, not Workload Identity Federation as a whole. That request, sent from outside your network with no credentials, tests whether Anthropic can fetch your trust domain's public keys. A federation issuer in `discovery` mode depends on that, because the mode needs a public issuer.

When Anthropic can't reach your Idira Secure Workload Access (SWA) issuer, give Anthropic the public keys another way, by choosing one of the other JWKS source modes for the federation issuer. A JWKS (JSON Web Key Set) is the set of public keys for the tokens that your trust domain signs.